The visible-character check in Update Bundle refuses `instructions` text that isn't empty but has no visible character, such as text with only white space. Such text doesn't clear a Claude Tag Bundle's instructions. The response is `400`, unless the text is identical to the stored instructions, in which case the check is skipped. Instructions on a Slack channel or workspace accept different values, and the same text clears them. The Claude Tag API is a beta for Claude Enterprise organizations only.